**Q: How is the rationale memo from /portfolio-rebalance-review supposed to be handled, and can I forward parts of the review to a client?**

The portfolio-rebalance-review skill in Anthropic's Claude for Financial Advisors plugin treats the rebalance rationale memo as a books-and-records item, one that other people read without the chat around it. Claude is told never to appear in the output file as "I", "me" or "my"; the review is written in the advisor's voice or in none. For sharing, the skill directs that anything the advisor gives a client be run through the `/compliance` skill first. It also treats client portfolio and account data as confidential, so the file includes only what the review needs.